**Q: I'm setting up my first Visual Studio project for the Zoom Windows Meeting SDK. The SDK download has `bin`, `h` and `lib` folders, and I'm not sure which setting should point to which. Can someone walk me through it?**

Three settings under Configuration Properties take care of it, according to the deployment guide in the Zoom plugin for Claude (in Anthropic's knowledge-work-plugins GitHub repository), which is based on Zoom Windows Meeting SDK v6.7.2.26830:

- General → Output Directory: `...\bin`
- VC++ Directories → Include Directories: `...\h`
- VC++ Directories → Library Directories: `...\lib`

The `h` folder holds the header files, `lib` holds the link libraries, and `bin` holds the runtime DLLs. Development needs all three folders, while a released app needs only the files from `bin`.